Capacity planning for a Claude API workload has to include calls that produce no answer. Consider a security product whose benign prompts are sometimes declined by a safety classifier: every one of those calls is counted toward the rate limits, including any that carry no charge. These declined calls are refusals, HTTP 200 responses whose `stop_reason` is `refusal`.